**`output_tokens_details` needs a presence check (Claude Python SDK)**

`response.usage.output_tokens_details` holds `thinking_tokens`, the count of tokens that a Claude API request spent on thinking. Confirm that the details object exists before reading from it. An assignment expression does the check and the binding in one line. These statements belong inside an agent's tool loop, right after each request, with both counters reset to zero at the start of a turn:

```python
output += response.usage.output_tokens
if details := response.usage.output_tokens_details:
    thinking += details.thinking_tokens
```